**A clean `terraform plan` proves nobody enabled our federation rule in an extra workspace, doesn't it?**

It doesn't. When someone enables a federation rule in another workspace outside Terraform, the Anthropic Terraform provider takes no action and the rule remains enabled there. An ordinary plan reports no changes. To see the addition in the rule's `workspace_ids` attribute, run:

```bash
terraform plan -refresh-only
```

Run it before applying, because the next `terraform apply` writes the updated list into state, and later plans no longer surface it. The Compliance API keeps a record of these federation rule changes and who made them. While `applies_to_all_workspaces` is `true`, such a change only edits the list, as the rule is already enabled everywhere.